**Briefing: RAINN and Claude**

**The organization.** RAINN stands for the Rape, Abuse & Incest National Network. For more than 30 years it has connected survivors of sexual violence with confidential support through its National Sexual Assault Hotline and its online services. The hotline is staffed by support specialists, highly trained, trauma-informed professionals who provide free, confidential crisis intervention and support 24/7, both to survivors and to their loved ones.

**The interview.** Anthropic published a customer Q&A with William Bondurant, RAINN's CTO, under its Beneficial Deployments category, which lists RAINN as a small organization in North America. The conversation covers how RAINN's engineering team uses Claude Code to build the infrastructure behind crisis support, while the support itself stays fully human.

**The principle.** As RAINN has adopted Claude across its operations, it has held that AI's role is to connect survivors with human support faster, not to replace people. Bondurant stated it directly: "We're not putting a bot up to triage people. Our mission is to put a survivor in contact with a trained human. Everything Claude does at RAINN is on the way to that connection, not in place of it."

**Use beyond engineering.** Bondurant described Claude as RAINN's "connector." In his account, it lets the organization run one suite, integrated with the applications it already uses, in place of a stack of separate solutions. His example was the finance team, which works inside Excel using connectors that Claude provides to RAINN's accounting and personnel management tools.